A second-model check in `/claude-api hillclimb` is one extra eval run of the winning version on each other model that the tuned artifact will serve. It happens before the winner is recommended, and the final report gives numbers per model. The reason is that failures are model-dependent, so a win measured on one model doesn't transfer by default. The check applies only when the artifact, meaning the part of the Claude-powered app that was tuned, will be used with more than one model.